**Q: I'm trying to trace why MCP changed something. Is there one place where decisions are logged?**

Every Model Context Protocol (MCP) decision is documented publicly under SEP-994 (created 2025-07-17), but the location depends on the kind of decision:

| Kind of decision | Where it is recorded |
| - | - |
| Technical | GitHub Issues and SEPs |
| Governance | GitHub Issues and SEPs |
| Specification change | Changelog on the MCP website |
| Process change | Community documentation |

SEPs are the project's numbered proposals, like SEP-994 itself. To see what changed in the specification, check the changelog. To trace a technical or governance call, search GitHub Issues and the SEPs.